Someone who uses Claude Duet on a phone or in a browser and wants a dedicated desktop window for it can keep everything they have: one account, with its chats and tasks, carries over. The app that provides this window is Claude Duet for Mac. Pro, Max, Ultra, and Team subscribers can use it, while access on Enterprise plans is limited to the private beta.